Ben wants Claude to fix a layout bug in his game studio's website while he works on something else. The code lives on GitHub, and he wonders how a remote machine would fetch it and hand changes back.

Claude Code cloud sessions, which run on cloud infrastructure, need access to his GitHub repositories to clone code and push branches. He can grant it in two ways:

* **Claude GitHub App**: authorize it during web onboarding. Sessions reach any public repository, plus private ones where the app is installed.
* **`/web-setup`**: run it in the terminal to send his local `gh` CLI token to his Claude account. Sessions reach whatever that token can access.

On Team and Enterprise plans, `/web-setup` is hidden until an Owner turns on Quick setup. Organizations with the HIPAA configuration can't use `/web-setup`, and those with Zero Data Retention can't use cloud session features.